**Teammates keep asking what our eval metrics mean. Where should I write the definitions so people can find them?**

Write them in `metrics.md`. In a Claude eval built with `/claude-api build-eval`, that file is the place for a metric's qualifiers, units and definition. The `label` you give each metric under `metrics` in `.claude/hillclimb/<flow>/_state.json` is only a short display name and should be 14 characters or fewer. The full viewer's legend has limited width and cuts longer labels off with an ellipsis, so a definition packed into the label won't be fully readable.

For example, label a metric `Tone match` (10 characters), then use `metrics.md` to record that a judge scores it, what scale it uses and what earns the top score.